A sound engineer in a small town keeps sketching ideas for musical gear but cannot afford to hire anyone. She wonders whether anybody has run a business like that with no staff at all, and where she could hear about it.

One Code with Claude session addresses that case. Its page address carries the title "I built an entire music tech company with Claude", and its description presents a music tech company run from Estonia with zero employees. The example suits her because the description pairs that headcount with a list of products being shipped, including a macOS gesture-to-MIDI app and Eurorack modules, and lists Claude across engineering and go-to-market work.

She can find the session page at claude.com/code-with-claude/session/ldn-ext-i-built-an-entire-music-tech-company-with-claude. The zero-employee figure is the session description's own claim.